**Closing gaps in Bash permission rules**

A team lead wrote rules so that Claude Code refuses certain shell commands and freely runs file searches. He feared that prefixing a refused command with `sudo` would slip past, so he began duplicating every rule per prefix.

Claude Code's Bash permission rules, which allow or deny shell commands by pattern, were tightened in 2.1.113 (April 17, 2026):

- Deny rules began matching commands wrapped in `env`, `sudo`, `watch`, `ionice`, `setsid` and similar exec wrappers, programs that launch another command.
- `Bash(find:*)` allow rules stopped auto-approving `find -exec` and `find -delete`.
- On macOS, `/private/{etc,var,tmp,home}` paths became dangerous removal targets under `Bash(rm:*)` allow rules.

His duplicates for those wrappers became unnecessary. This command also lost automatic approval under his `Bash(find:*)` rule:

```bash
find . -name "*.log" -delete
```